`budget_tokens` belongs to manual extended thinking, and Claude Fable 5.2 and Claude Mythos 5.2 don't accept it. This setting returns a 400 error on both:

```text
thinking: {type: "enabled", budget_tokens: N}
```

These models always run adaptive thinking, so the decision about when to think and how much rests with the model. The control that a developer has is effort, the parameter for depth of thinking. All five effort levels are supported, with `high` as the default.